**Q:** We're moving our support bot, Juniper, onto Claude Managed Agents. I've heard that crediting Claude means renaming the bot "Claude Agent". Customers know it as Juniper, so must the name go?

**A:** It can stay. Partners who have an existing agent name may use the form "{YourAgentName} Powered by Claude" under the branding guidelines for Claude Managed Agents, which is in beta. For your bot, that reads "Juniper Powered by Claude". "Claude Agent" is a different allowed name, preferred for dropdown menus, and you aren't required to adopt it. Since Claude branding is optional for partners, plain "Juniper" works too. Whichever you choose, the product should maintain its own branding and not appear to be Claude Code, Claude Cowork, or any other Anthropic product.